A paralegal notices a capitalized banner on an internal contract review but none on a reply letter meant for a member of the public, and asks whether that is a mistake.

It is intended. The practice profile template of the privacy-legal plugin, in Anthropic's claude-for-legal GitHub repository, sets a work-product header by user role for DPA reviews, privacy impact assessments, reg-gap analyses, policy-monitor sweeps and triage outputs.

For a lawyer or legal professional:

```
PRIVILEGED & CONFIDENTIAL — ATTORNEY WORK PRODUCT — PREPARED AT THE DIRECTION OF COUNSEL
```

For a non-lawyer:

```
RESEARCH NOTES — NOT LEGAL ADVICE — REVIEW WITH A LICENSED ATTORNEY BEFORE ACTING
```

The header is omitted on externally facing deliverables: DSAR (data subject access request) response letters, regulator responses and client communications. The template also tells users to confirm the correct marking for their jurisdiction and matter before sending.